**Design note: exit paths of an async tool loop on the Claude Messages API**

*Context.* The application calls the Messages API directly with a model that supports async tools, which are tools whose work continues in the background after the call gets a running result. The SDK's tool runner isn't an option, because it lacks async tool support.

*Why several calls can be open at exit.* Claude Platform supports parallel tool use, in which a single response holds calls to multiple tools, and async tools can be among them. One response may therefore start more than one background job, so the exit code has to cover a set of running calls.

*Early exits.* A stop reason tells the application why a response ended. The stop reasons that end the loop early include these two, and the loop needs handling for both:

- `max_tokens`: report the early stop, raise `max_tokens` in the loop, and run the program again.
- `refusal`: treat it as the end of the loop too, and let the cleanup below run.

Claude ending its turn while a call still runs is a different case. The loop keeps going, waits up to a time limit, and sends the late result. That limit should be longer than the slowest tool takes.

*Cleanup.* Whatever stops the loop, including a failed request or an error during a wait, a Python `finally` block does two things without sending a request. It adds unsent final results to `messages`, and it stops each running call's work and ends the call with a `failed` result. An application that will resend the conversation saves `messages` right after that cleanup, even if the loop failed.